To compare an existing agent's settings with the "Secure your Managed Agents deployment" guide without changing anything, use the read-only security check in the `claude-api` skill bundled with Claude Code:

```text
/claude-api managed-agents-secure
```

To create a new agent on Claude Managed Agents (beta) by answering interview questions as Claude guides the setup, the same skill offers an onboarding flow:

```text
/claude-api managed-agents-onboard
```